**We're adding resumption to an agent that leans on tools. What tool-related state has to cross the pause?**

Two rules cover tool state when a turn pauses under Resumable Messages, which is in beta on the Claude API.

The first concerns client tool calls. If the paused response's `content` includes a complete `tool_use` block, send that block back in the turn's `assistant` message without a `tool_result`. The habit of answering each tool call straight away doesn't apply to a resuming request.

The second concerns containers. If a response returned a `container`, the resuming request sends the container ID as well as `resumption.token`. When you plan to resume later, store the latest container ID with the request, the complete blocks and the last token, which expires after 24 hours.